**Q: We already log timestamps and user names for Claude calls. Why would I also keep the response ID? Seems redundant.**

The response ID is the value that Access Transparency uses to name a request. Every Claude Messages API response body has an `id` of the form `msg_...`. When an Anthropic reviewer views covered content, the resulting `anthropic_access` event in your Compliance API Activity Feed carries that same ID in `resource_details.id`. Store `id` in the same record as your internal metadata, such as the application, end user, or conversation that produced the request. When an event arrives, look up its `resource_details.id` in those records, and you know exactly which request was viewed and which app, user, or conversation it came from.